**Process-exit errors and CLI stderr**

Process-exit errors in the Claude Agent SDK for TypeScript describe a failed child process, the CLI. Version 0.3.211 improved them to include the CLI's stderr output. With that text in the error, a failed child reports the actual cause of its failure, where earlier versions gave only an exit code.